A backend developer is planning a coding assistant for her team and wants to know, before writing anything, which models she can call from Azure and whether the features she relies on are there.

When Claude became generally available in Microsoft Foundry, two models were available to start: Claude Opus 4.8 and Claude Haiku 4.5. Both were offered through the Messages API, with core capabilities like prompt caching and extended thinking. Anthropic said these support use cases ranging from coding and agentic work to complex reasoning.

Anthropic also said it would continue expanding what is available in Foundry over time, so that list describes the launch. If she needs the full set of API features or a model not yet on Azure, Anthropic points to the "hosted on Anthropic" option in Foundry.